# Release status and data handling of multiagent orchestration

Claude Managed Agents can run several agents within one session: an agent delegates to subagents, writes workflows that run many agents in the background, or consults an advisor model. Three properties describe the terms under which this feature, multiagent orchestration, is offered.

## Beta status

No model has the feature outside beta. Beta headers give access to experimental features before they join the standard API, and the one required here is `managed-agents-2026-04-01`. A request that uses multiagent orchestration has to include it.

## Retention

Zero data retention (ZDR) doesn't cover multiagent orchestration, apart from self-hosted Managed Agents under Legacy ZDR. Sessions are stateful resources. A transcript persists until you delete it, so removing one is an action that you take.

The data-handling terms apply to three endpoints:

- `/v1/agents`
- `/v1/sessions`
- `/v1/environments`

## HIPAA

Multiagent orchestration is not eligible for HIPAA. The status is shared by every Managed Agents sub-feature, so no choice of `multiagent` settings makes an agent eligible.

## Summary table

| Property | Status | Exception |
| --- | --- | --- |
| Release stage | Beta on every model | None |
| Required header | `managed-agents-2026-04-01` | None |
| ZDR | Not eligible | Self-hosted Managed Agents under Legacy ZDR |
| HIPAA | Not eligible | None |
| Transcripts | Kept until you delete them | None |

The ZDR and HIPAA rows differ in one respect: the ZDR status has a self-hosted exception, and the HIPAA status has none.